dsql is a component of the Databases on AWS plugin in the Claude marketplace, and its purpose is building with Aurora DSQL. The plugin's listing gives dsql seven areas of work: managing schemas, executing queries, handling migrations, diagnosing query plans, diagnosing cluster performance, loading data and developing applications. Two of those seven are diagnostic, one aimed at query plans and the other at the performance of a cluster.